Detector D21 in the anthropics/healthcare fraud-detection skill finds other coverage by scanning for overlapping `enrollment` spans with a different `program`. Other coverage that a payer already knows about, listed in its coordination-of-benefits / third-party-liability (COB/TPL) file, is loaded in that same form: extra `enrollment` rows that use the other payer's `program`. Building a separate `cob` table is ruled out. Claude receives both instructions from the skill's LOAD-CLAIMS.md guide.